# Support thread: "Our cost data has a workspace we never created"

**Developer:** We have a Claude Console organization and pull daily cost from the beta Usage and Cost Analytics API with the Python SDK. One `wrkspc_` ID in the output isn't in our List Workspaces results.

```python
import anthropic

client = anthropic.Anthropic()

rows = client.beta.organization.analytics.cost.list(
    starting_at="2026-09-01T00:00:00Z",
    ending_at="2026-09-08T00:00:00Z",
    time_bucket_width="1d",
    group_by=["workspace_id", "model", "service_tier", "context_window",
              "inference_geo", "cost_type", "token_type"],
    limit=1000,
)

for row in rows:
    print(row.starting_at, row.group.workspace_id, row.group.cost_type, row.cost.amount)
```

**Reply:** The call is correct, and so is the way the loop reads the day from `row.starting_at`, the dimensions from `row.group` and the figure from `row.cost.amount`. The ID may belong to your default workspace. It has its own `wrkspc_` ID like any other workspace, and cost rows show that ID in `workspace_id`. List Workspaces skips the default workspace unless you pass `include_default=true`.

**Developer:** Can I confirm that for this one ID?

**Reply:** Send it to Get Workspace. If the result has `"name": "Default"`, it's the default workspace. The same ID is accepted by the `workspace_ids[]` filter when you want to report on that workspace alone.

**Developer:** Confirmed. A second request from our managers is Claude Code cost for each person.

**Reply:** Use the same cost endpoint with `products[]=claude_code&group_by[]=actor`, which limits the rows to Claude Code and splits them by the identity that made the requests. As a Claude Console organization you can also call the Claude Code Analytics API, which reports per-user Claude Code activity and estimated cost.